**`claude plugin test`**

`claude plugin test` is the Claude Code command that runs a mod's tests. A mod is a plugin directory whose entry point is a hooks module, and its tests are the files whose names end in `.test.ts` or `.test.tsx`. These files are optional, unlike the manifest, `hooks/hooks.json`, and the hooks module.

```bash
claude plugin test
```